`modernize-verify`, the Code Modernization plugin's command for independently re-checking that modernized code behaves like the legacy system, has a firm rule about test files. When test files have been removed or changed, the command treats that as a matter for a person's review. It tells Claude never to undo those changes itself. The rule sits among the next steps for a module whose verdict is PARTLY PROVEN or NOT PROVEN.